**Many syncs later, the local file still differs**

A session has made plenty of tool calls, the worker has synced repeatedly, and a memory file that a shell command rewrote still shows the rewritten text. Syncing alone doesn't repair it. The file is overwritten only after that particular memory gets a new version in the store, at the sync that follows. Otherwise the altered file lasts until the worker is finished with the session and deletes the store's directory. This is how Claude Managed Agents self-hosted sandboxes (beta) treat local changes to a store attached with `access: "read_only"`.